**`MCP_CONNECTION_NONBLOCKING` in Claude Code**

`MCP_CONNECTION_NONBLOCKING` was added in Claude Code 2.1.89 for `-p` mode. Set to `true`, it skips the MCP connection wait entirely:

```
MCP_CONNECTION_NONBLOCKING=true
```

The same changelog entry bounded connections to `--mcp-config` servers at 5 seconds, where Claude Code had previously blocked on the slowest server.